An analytics vendor stored `approved = true` for an insurance client in its own database at onboarding. The team never looks again, assuming that the Claude API would start rejecting calls if anything changed.

That assumption fails on two counts. Anthropic can withdraw an end customer's approval for zero data retention (ZDR), and a request sent through the wrong workspace returns no error. A stale flag could therefore keep an unapproved client in the ZDR workspace without any failed call to reveal it.

On Claude Platform, the remedy is a scheduled check of every end customer's user profile, retrieved by ID. In the Python SDK:

```python
client = anthropic.Anthropic()

profile = client.user_profiles.retrieve(profile_id)

print(profile.programs)
```

The job reads `programs.efs.features.data_retention_exemption.status`. When the value is no longer `active`, the vendor moves that client's requests back to the workspace with 30-day retention.